`permissions.additionalDirectories` gives Claude file access in Claude Code to directories outside the one you started in, treating them as additional working directories. The value is an array of directory paths, and the key is unset by default. File access doesn't bring configuration with it: most `.claude/` configuration is not discovered from these directories.

```json
{
  "permissions": {
    "additionalDirectories": ["../docs/"]
  }
}
```